**`thread_fingerprint_mismatch` on a refusal retry, but I never set `thread`**

*I run the Claude SDK tool runner with the refusal fallback middleware. A follow-up request got refused and the retry failed with this error. Where does a thread come from?*

It comes from the tool runner, which uses a message thread by default. A message thread keeps one model. The client-side refusal fallback middleware (beta) changes `model` when it retries a refused request, but it keeps `thread`. The retry of a continue request therefore names a different model on the same thread and fails with `thread_fingerprint_mismatch`. To fix it, turn off the thread in the tool runner. For Create a Message calls that you write yourself, send requests through the middleware without `thread`.